Before releasing revised crop-advice rules to farmers, an agriculture app's developer wants a test run against exactly the revision he just uploaded. Two colleagues upload their own revisions to the same bundle throughout the day, so "whatever is newest" may not be his.

The bundle is a custom Agent Skill on the Claude API. `client.skills.versions.create` returns an object whose `id` identifies that version, and passing it as `version` selects it. In Python:

```python
from anthropic.lib import files_from_dir

client = anthropic.Anthropic()

new_version = client.skills.versions.create(
    skill_id="skill_01AbCdEfGhIjKlMnOpQrStUv",
    files=files_from_dir("crop_skill"),
)

response = client.messages.create(
    model="claude-opus-5-6",
    max_tokens=4096,
    container={
        "skills": [
            {
                "type": "custom",
                "skill_id": "skill_01AbCdEfGhIjKlMnOpQrStUv",
                "version": new_version.id,
            }
        ]
    },
    messages=[{"role": "user", "content": "Draft planting advice for April"}],
    tools=[{"type": "code_execution_20250825", "name": "code_execution"}],
)
```

Skills require the code execution tool shown in `tools`. Writing `"version": "latest"` would use the newest version, whoever in the workspace uploaded it.